Someone opens Cowork from claude.ai on mobile, a colleague starts Claude Tag in Slack, and a third person works in a thread of a project in the new projects experience. A Claude Enterprise reviewer finds all three through the Compliance API's remote session endpoints, the last two under beta coverage. Their `product_surface` identifiers are, in order, `cowork_remote`, `claude_tag` and `claude_projects`. The first value also marks cloud Cowork sessions begun on claude.ai web and cloud runs of Cowork scheduled tasks.